Kwame's travel-booking app shows a green "Connected!" badge the moment it tells the agent that the user finished signing in. Now and then a second sign-in prompt appears right under the badge, and users write in confused.

The app uses Claude Managed Agents on Amazon Bedrock (beta header `managed-agents-2026-04-01`). There, an MCP server asks a person to sign in or give consent through an `agent.mcp_elicitation` event, and the application replies with a `user.mcp_elicitation_response`. Sending type `accept` is no proof that the consent worked. Only the MCP server knows whether it succeeded, and it can ask again with a new `agent.mcp_elicitation` event.

Kwame should stop tying the badge to `accept` and keep handling `agent.mcp_elicitation` events after each answer, showing the person any new request that arrives.